Project usage endpoints come in two versions in the Claude Enterprise Analytics API:

```
/v1/organizations/analytics/apps/chat/projects
/v1/organizations/analytics/projects
```

The first reports classic projects only, where a project bundles chats. The second reports the new projects experience, where a project is one ongoing conversation in which Claude coordinates related work and starts a thread for each task. Since no project ID appears on both, covering all of an organization's project usage requires a call to each.